**Pareto frontier: what the cutover decision reads from**

A Pareto frontier contains the options that no other option beats on both axes at once. In Claude API cost optimization the options are candidate configurations, each plotted as eval score against cost per task. The production cutover decision is read from that frontier. The cost axis is per task because API spend is optimized in cost per completed task, not cost per token.